Turning Claude off doesn't make every Slack channel removable through the Claude Tag API, the beta available to Claude Enterprise organizations. Two cases fail whether Claude is on or off, and no organization is exempt from them. If the target is a group direct message, leave it out. If it carries certain settings that an owner controls in claude.ai, a restricted runner pool for instance, the removal has to be done there by an organization owner. Both failures leave the channel untouched and arrive as a `400` response that has no `error_code`.